**Sequence of a run: the Claude Cookbooks `add-registry` command**

The `add-registry` command in anthropics/claude-cookbooks directs Claude to add one notebook to `registry.yaml`. Its instructions define three working steps (read the notebook, check the author, generate the entry) and an output procedure in which the user reviews each change. Laid out in order, a run looks like this.

**First: reading.** Claude opens the notebook at the path it was given so that it understands the content.

**Second: the author question.** Claude asks the user for the GitHub username of the person who wrote the notebook.

**Third: the lookup.** Claude reads `authors.yaml`, the file of author details, and checks whether that username appears as a key.

**Fourth, only for an author who is not there: collecting details.** Claude asks the user for the author's details so they can be added to `authors.yaml`.

**Fifth: drafting.** Claude generates the `registry.yaml` entry, using the username from the author check.

**Sixth, again only for a new author: the first review.** The user sees the proposed `authors.yaml` entry, and Claude adds it after approval.

**Seventh: the registry review.** The user sees the proposed `registry.yaml` entry.

**Last: the edit.** With the user's approval, Claude uses the Edit tool to append the entry to `registry.yaml`.

When the username already exists as a key, the fourth and sixth stages drop out, and the user reviews only the registry entry.